**Q: Do I have to write my own summarize-and-restart logic for long Claude conversations, or is something built in?**

Something is built in. Anthropic's first-party API provides a robust, tested version of compaction, the technique of summarizing a conversation that nears the context limit and continuing from the summary. It brings three things: automatic triggering at a token threshold, a typed content block that slots natively into the conversation, and correct tool-use pairing. The Claude Cookbook (March 20, 2026) also shows a hand-written version of about 25 lines, but that one is a minimal sample meant to make the mechanism concrete. Either way, compaction costs inference because the summarizer model runs.